**We validated the PNG itself and it's fine. Could something else in the same API call make Claude's MCP connector skip it?**

Yes. Even with the `mcp-client-2026-11-21` beta header and a good file, the MCP connector can leave a tool's image out because of what is happening on the request:

- Tool result clearing is turned on.
- A fallback model took over before the tool returned the image.
- The request includes a tool or MCP server that the API recognizes as a health or finance service.

The third is easy to miss, because it concerns which tools and servers the request includes, so review your whole `tools` array and `mcp_servers` list. These situations can cause an omission, though not necessarily every time. When it happens, you and Claude both receive a `text` block where the image would have been.